The trade-study-report skill in the Claude for Manufacturing plugin treats criterion weights with suspicion. In its view, a trade study's weighted total looks objective but is only arithmetic on numbers that someone typed in, and one of those inputs, the weights, is "a judgment call dressed up as a fact." Its illustration: somebody in a room decided cost was 30% and weight was 25%, while a different reasonable person in the same room might have said 28 and 27.